Write access to an Enterprise Frontier Safeguards (EFS) bucket has one permitted use. EFS, Anthropic's beta Zero Data Retention offering for Claude, stores safety data in a bucket that you own. If that bucket receives Safety Cases, which people at your organization review, your team may write its response files there. Don't write anything else to the bucket, and leave the rest of its contents as they are.